Lucia produces podcasts, and her agent set up a helper during yesterday's work. Today she looks for that helper among her saved agents and cannot find it.

If the agent defined the helper itself, it was an inline agent. In the beta Claude Managed Agents API, an agent defines an inline agent on its own, either in a workflow run's plan or when it spawns a session thread, and the inline agent is not saved. That explains the absence. A predefined agent, by contrast, is a saved agent in `predefined_agents`.

Whether an agent may do this is controlled by `BetaManagedAgentsMultiagentInlineAgents`, which has an enabled and a disabled variant. Lucia's developer chooses through `BetaManagedAgentsMultiagentInlineAgentsParams`, using `BetaManagedAgentsMultiagentInlineAgentsEnabledParams` to permit inline agents or `BetaManagedAgentsMultiagentInlineAgentsDisabledParams` to forbid them.